**Q: After we moved our self-hosted Claude Managed Agents server from the Claude API to Amazon Bedrock, `metadata.user_id` vanished from the request bodies. Bug?**

That's expected, because the destination of a model call decides whether it carries the field.

The server sends `metadata.user_id` on calls to:
- the Claude API
- Microsoft Foundry
- a model gateway that accepts the same requests as the Claude API

The server never sends it on calls to:
- Amazon Bedrock
- Claude Models on Google Cloud (Google managed)
- a model gateway that takes another request format

Where it is sent, the field holds the label `cma-server`, unless you choose another identifier with `inference.metadata.user_id`.